# How to stop a Python tool runner when a tool fails

The tool runner (beta) in the Claude API's Python SDK doesn't let a tool's exception end the loop. It catches the exception and hands Claude a tool result marked `is_error: true`, containing the exception's type and message but no stack trace. To stop early or apply your own handling, look at the results before they're sent.

1. Iterate over the runner.
2. When `message.stop_reason` is `"tool_use"`, call `runner.generate_tool_call_response()`. You get a dict shaped like `{"role": "user", "content": [...]}`.
3. Test each block with `block.get("is_error")`.
4. Raise to end the loop, or log the failure and continue so that Claude deals with it.

Here `my_tool` is a tool defined elsewhere, and the model is Claude Opus 5.6:

```python
import json
import anthropic

client = anthropic.Anthropic()
runner = client.beta.messages.tool_runner(
    model="claude-opus-5-6",
    max_tokens=1024,
    tools=[my_tool],
    messages=[{"role": "user", "content": "Run my_tool with the query 'hello'."}],
)

for message in runner:
    tool_response = None
    if message.stop_reason == "tool_use":
        tool_response = runner.generate_tool_call_response()

    if tool_response is not None:
        for block in tool_response["content"]:
            if block.get("is_error"):
                raise RuntimeError(f"Tool failed: {json.dumps(block['content'])}")

    print(message.content)
```

For the stack trace, read your logs. Each time a tool raises an unhandled exception, the Python SDK records the full exception through the standard `logging` module. It is the only SDK that logs failed tools.

To turn on the SDK's logging, which covers request and response detail, set an environment variable that the TypeScript and Java SDKs also read:

```bash
export ANTHROPIC_LOG=info   # or debug for more verbose output
```